**Briefing: Anthropic's Connectors Directory for Claude (July 14, 2025)**

**What was launched.** On July 14, 2025, Anthropic introduced a new directory of tools that connect to Claude. The announcement, titled "Discover tools that work with Claude" and filed under the Claude apps product, said that users could explore these tools and try them with a single click.

**Which connectors were featured.** A connector is a link between Claude and another app or service. Anthropic's partners built the new connectors featured at launch, and these reached two kinds of software:

- Remote services like Notion, Canva, and Stripe
- Local desktop applications like Figma, Socket, and Prisma

**What Anthropic claimed.** In Anthropic's account, connectors give Claude access to the same tools, data, and context that the user has. The company described the result as a change "from a helpful assistant into an informed AI collaborator," one that gives more relevant responses and can work with people directly in their tools.

**Who had access at launch.** Availability depended on what a person wanted to use. The directory itself was open to all Claude users, on web and on desktop. Local desktop extensions came through the Claude Desktop app. Connectors to remote apps and services carried a plan restriction: only paid plan users could use them. A user without a paid plan could therefore open the directory on July 14, 2025, but could not use a connector to a remote service such as Notion, Canva, or Stripe.